**Q: The MCP SDK has "TypeScript" in its name, so I figure I can't use it from plain JavaScript. What should I install for Claude's quickstart server instead?**

Install that same SDK. The MCP TypeScript SDK also works from plain JavaScript, which is the language of the server in Claude's MCP server quickstart. The project has two dependencies: the SDK and `zod`, which the SDK uses to describe tool inputs.

```bash
npm install @modelcontextprotocol/sdk zod
npm ls --depth=0
```

The second command confirms what installed by listing both packages with their versions:

```text
mcp-quickstart@1.0.0 /path/to/mcp-quickstart
+-- @modelcontextprotocol/sdk@1.30.1
`-- zod@4.6.5
```

The quickstart was verified with those versions, `@modelcontextprotocol/sdk@1.30.1` and `zod@4.6.5`.